**Q: We use Claude Tag in Slack and want it to reach our internal systems. Do we have to save a credential inside Claude for that?**

No. Claude Tag has a feature called Federated agent access for this situation. In Slack channels, Claude Tag acts under its own agent identity instead of acting as any person. Federated agent access lets that identity prove itself to your systems with a short-lived, signed identity token, so no credential for those systems needs to be stored in Claude. Your system accepts the token and decides what the agent may do. The feature works in Slack channels. It doesn't work in one-to-one direct messages from members who have connected a Claude account, because those conversations run under the individual's own account.